# Troubleshooting the Claude API's Delete a Memory Endpoint (Beta)

These entries cover calls that delete a single memory from a memory store.

**The request fails with HTTP 409, and the memory is still there.**
Check whether the URL includes the `expected_content_sha256` query parameter. With this optional parameter, the Claude API deletes the memory only when the memory's current `content_sha256` equals the value you sent. Differing hashes produce a 409, and nothing is removed. Compare your value with the memory's current hash, and confirm that you wrote it as 64 lowercase hexadecimal characters.

**You are unsure which ID belongs in which part of the path.**
The prefixes tell them apart. The ID that begins with `memstore_` is the `memory_store_id`, which identifies the store holding the memory and comes first. The ID that begins with `mem_` is the `memory_id`, which identifies the memory to delete and comes last.

**List Memory Versions still returns versions of a memory you deleted.**
This is expected behavior. Deleting a memory doesn't delete its versions, and List Memory Versions returns them while they are retained. Every version is kept for at least the version retention period after it was written, unless the memory store itself is deleted. Seeing versions in that list is therefore no sign that the delete failed.

**The response shows the same ID twice.**
The confirmation object, `BetaManagedAgentsDeletedMemory`, reports the deleted memory's ID in both `memory_id` and `id`. Read `memory_id`. The `id` field is deprecated, and code that depends on it should switch to `memory_id`.